**Q: I opened Claude looking for the Connectors tab and couldn't find it. Did Anthropic get rid of connectors?**

No, they moved. Anthropic's Claude changelog announced that one Plugins page replaced the three separate tabs for Skills, Connectors, and Plugins. The changelog entry is titled "Plugins, skills, and connectors move to one Plugins page," and that describes the change: all three kinds of item are now found on a single page in Claude. If you used to switch between tabs to reach a connector or a skill, you now open the Plugins page for either one. The Skills tab and the old Plugins tab were replaced in the same change as the Connectors tab.